Ten dollars per million tokens (MTok) is twice the $5 base input price of Claude Opus 4.5, and it is what a write to the 1-hour prompt cache costs on that model. A write to the 5-minute cache is $6.25 / MTok, also above base. The saving appears when cached tokens are read, at $0.50 / MTok. A separate reduction, half off input and output, applies to Claude Opus 4.5 requests sent through the Batch API.